# Questions Developers Ask Once a Managed Agents Session Goes Idle

These answers cover Claude Managed Agents (beta) with the TypeScript SDK, where sessions live under `client.beta.sessions` and files under `client.beta.files`. A session is one run of a stored agent.

**Where should my agent leave results so that my application can get them?**
In `/mnt/session/outputs/`. Files written to that directory during the session can be fetched later: list the session's files with the Files API, then download them.

**I received `session.status_idle`, yet `client.beta.files.list` returned nothing. Why?**
Indexing trails the event by roughly 1-3 seconds, so output files may not appear in a list requested immediately. Retry once or twice when the list is empty.

**How can I see what state a session is in and what it has used?**
Retrieve it by ID and read `status` and `usage`:

```typescript
const session = await client.beta.sessions.retrieve("sesn_011CZxAbc123Def456");
console.log(session.status, session.usage);
```

**Is there a way to see my sessions without knowing their IDs?**
Yes. The `list` method is called without a session ID:

```typescript
const sessions = await client.beta.sessions.list();
```

**What calls exist for a session I am finished with?**
There are two separate methods, and each takes the session ID:

```typescript
await client.beta.sessions.archive("sesn_011CZxAbc123Def456");
await client.beta.sessions.delete("sesn_011CZxAbc123Def456");
```

The first archives the session and the second deletes it.